An architecture studio has Claude draft building specifications, with a server tool pulling in product details along the way. The studio uses Resumable Messages (beta), so when a turn pauses, the developer's own loop sends a resuming request to continue it. She set `max_tokens`, `server_timeout_minutes` and the tool's `max_uses`, and she assumed that those would cap the whole specification.

They don't. Each of the three limits only one request, and a loop that resumes every pause can send many requests in a single turn. The API bills each request that it serves.

The fix belongs in her loop. After every response, she adds that request's `usage` to a running total for the turn and compares the total with a limit that the studio picks. Once the total reaches that limit, the loop stops resuming.